An aquarium's maintenance agent on Claude Fable 5.2 ends its run with "T3-drift fixed," a label that it coined while working, and it mentions the failing pump last.

Anthropic's "Communicating clearly" system prompt text, meant for final reports and handoffs, addresses both problems. It asks for key points in the first few sentences and for progressive disclosure, so that early lines don't depend on ideas explained later. It also says:

```text
Do not use a term or abbreviation that you made up during the work. Say what the thing is in a way any reader would understand. Write mostly in the style of ASD-STE100 Simplified Technical English: short sentences, one idea per sentence, active voice, and consistently using the same word for the same thing.
```

Connected ideas go in flowing prose, and bullets are kept for lists of separate items. Unnecessary details are left out, while the key context stays.